**Regex for parsing yes/no permission replies in a Claude Code channel?**

Use this in your TypeScript inbound handler:

```ts
const PERMISSION_REPLY_RE = /^\s*(y|yes|n|no)\s+([a-km-z]{5})\s*$/i
```

It matches `y abcde`, `yes abcde`, `n abcde` and `no abcde`. The first capture group holds the verdict word and the second holds the request ID.

The character class `[a-km-z]{5}` mirrors the IDs that Claude Code generates for permission requests: five lowercase letters, never including `l`. Run the test after your sender check and before forwarding anything as chat. Lowercase the captured ID before returning it, because the `/i` flag also accepts capitals. Permission relay is part of Claude Code channels, which are in research preview.